"For the advisor" is a short part of the brief produced by /alts-brief, the alternative-investments skill in Anthropic's Claude for Financial Advisors plugin. It names every question the brief was written around rather than waiting on. Each item must be a question the advisor can answer in a word, not a default Claude has merely noted. The skill tells Claude to ask these questions in the markdown file and again in the chat, and never in the chat instead of the file.